**Q: Claude Code's telemetry shows every outside plugin as "third-party". Can I still count how many different ones are loaded without turning the names on?**

Yes. Count the distinct values of `plugin_id_hash` on `claude_code.plugin_loaded`, the OpenTelemetry event Claude Code logs once per enabled plugin at session start. The attribute is a hash computed from the plugin's name and its marketplace. Because it is deterministic, the same name and marketplace give the same hash, so distinct hashes let you count the third-party plugins loaded across your fleet while their names go unrecorded. You don't need `OTEL_LOG_TOOL_DETAILS=1`, the setting that reveals names, for this. Claude Code sends the hash only to the exporter you configured.